Two request templates drive a vocabulary flashcard app that is leaving Claude Opus 4.8 for Claude Fable 5.2. One is plain. The other was shelved after an attempt to get quicker answers returned only errors. The developer wants to reuse both without paying for extra speed.

The setting involved is fast mode, which Claude Fable 5.2 supports in Messages API requests as an opt-in. The plain template never sets `speed: "fast"`, so nothing about its speed handling has to change.

The shelved template still contains this:

```json
{"model": "claude-fable-5-2", "speed": "fast"}
```

Claude Opus 4.8 has no fast mode and rejected the setting with an error. Claude Fable 5.2 can run the same request in fast mode and charge fast mode prices for it. Since the flashcard app doesn't want that, the developer deletes `speed` from the template before reviving it.